**I'm new to MCP. My data is organized in folders but it isn't stored on a disk. Am I allowed to use file:// URIs for it?**

Yes. In the Model Context Protocol (MCP), specification version 2026-07-28, the `file://` scheme identifies resources that behave like a filesystem, and those resources do not have to correspond to a real, physical filesystem. A URI such as `file:///project/src/main.rs` can point at anything your server presents in a filesystem-like way.

One obligation comes with the scheme: a server that serves `file://` resources MUST sanitize file paths to prevent directory traversal attacks, in which a crafted path is used to reach locations outside the ones you meant to expose. The server must also validate every resource URI, whatever its scheme.